`dv360-creative-qa` is a review skill in Display & Video 360 Skills - Automations.app, a plugin in the Claude marketplace with 12 AI agent skills for Google Display & Video 360 (DV360). The plugin's listing says it reviews DV360 creative formatting, preview, landing destinations, creative approval and inventory compatibility. Creative is also one of the areas named in the plugin's overall description.